**Do I still need the fast mode beta header for Claude Fable 5.2?**

*On Claude Opus 5 we send `speed: "fast"` with `fast-mode-2026-02-01`, and we set the same speed on a Claude Managed Agents agent. What carries over?*

For Messages API requests on the Claude API, Claude Fable 5.2 supports fast mode without the `fast-mode-2026-02-01` header. Leaving the header in is harmless, because requests that include it continue to work.

The agent is another matter: take `speed: "fast"` out in Claude Managed Agents. In Messages API requests, keep the setting only when the model you're moving to is listed as having fast mode. If you keep it, re-baseline cost: Claude Fable 5.2 fast mode on the Claude API costs $16 USD per million input tokens and $80 USD per million output tokens.